A healthcare analyst has no companies reporting this week, yet her stocks can still move on a regulator's ruling or a chief executive's departure. She wants to know whether a drafted pre-market briefing would look beyond earnings. The morning-note skill in the earnings-reviewer plugin of Anthropic's anthropics/financial-services repository has a category for this, News & Events, one of three in its overnight scan. Under it, Claude is told to look for five kinds of item: M&A (mergers and acquisitions) announcements or rumors; management changes; product launches or regulatory decisions; analyst upgrades or downgrades from competitors; and macro data or policy changes affecting the sector. The ruling and the departure both appear on that list. So would a rival firm's downgrade of one of her names, or an unconfirmed takeover rumor.